**Q: I maintain custom hooks for Claude Code, and an agent view row now shows `hook output invalid:` ahead of a permission request. What is it telling me, and did the request get resolved?**

The request is still pending. That message appears when a `PermissionRequest` or `PreToolUse` hook returns output that Claude Code can't validate for the call the session is asking about. The row in agent view (`claude agents`, research preview) shows the hook event, then `hook output invalid:` with the validation error, and then the pending request's text.

If a hook fails in some other way, the row says the hook failed. In both cases the session keeps waiting on the same request. A peek reply can't answer a permission prompt, so attach with `→` while the reply input is empty.